Before asking for help with a vendor list, a bookkeeper wants to know what will actually be checked. She has spotted some odd characters and a few empty cells, and she suspects there are other problems she has missed.

The clean-data-xls skill in Anthropic's financial-analysis plugin (GitHub repository anthropics/financial-services) gives Claude a checklist for its detection step. It covers nine kinds of issue:

1. Whitespace
2. Casing
3. Number-as-text
4. Dates
5. Duplicates
6. Blanks
7. Mixed types
8. Encoding
9. Errors

The bookkeeper's empty cells come under blanks, which means empty cells in otherwise-populated columns. Garbled characters come under encoding. Detection is the second of the skill's four steps, so these checks happen after the data is scoped and before any fix is proposed or applied.